# True or false: diagnosing MCP tunnels in Claude Enterprise

In these statements, the tunnel client is the component that connects to Anthropic, and the proxy (`mcp-proxy`) routes requests to your MCP server.

**"Any tunnel in claude.ai can be checked this way."** False. A research preview tunnel qualifies only on release 3.0.0 or later. Its page gives it away with a **Beta** badge, a **Beta token**, or no **Connect tokens** section. Earlier releases need the upgrade from research preview or help from your Anthropic account team.

**"No `relay authenticated` line just after startup means the tunnel is broken."** False. In the first seconds, repeat the search of the `tunnel-client` log. A line that stays missing leads to the case of a tunnel client that never connects. Lines that omit a route name call for adding the route.

**"A Helm pod showing `2/2` under `READY` has met the connection requirement for readiness."** True. Being Ready takes at least one connection. Pods that remain below `2/2` are handled as a rollout that doesn't finish.

**"Every `at capacity` line needs capacity troubleshooting."** False. An older line from a Helm pod that shows `2/2` is exempt.

**"When `doctor` passes on Docker Compose, there is nothing to follow up."** False. The `doctor` command checks the tunnel client's connection to Anthropic after a failed request, and its result has a case to follow even when it passes.

**"A `401` in the proxy's `request completed` line can be normal."** True, before sign-in. The `status` field holds your MCP server's response.

**"Only `200` counts as success for a test tool call."** False. Either `200` or `202` at the time of the request means the tunnel works. Another status, or no line, means tracing where the request failed, and `404` can indicate a wrong path in the connector URL.